Claude Tag is Claude in Slack as a teammate. It works inside a Slack channel, and people approve every action. Anthropic gives this definition in its description of the webinar "Claude Tag on-call: A new teammate in your incident channel," which uses an incident channel as the setting for explaining what Claude Tag is and how it works.